Whether to migrate a codebase at all is the first question the Claude Code Migration Kit settles, and the answer may be "Don't migrate". The verdict comes in a read-only report that also makes the case for leaving, sketches the kit's six steps for the repo, and commits to three calls: preserve the structure or redesign, the cost of verification, and whether the tests survive. Claude Code writes it when given `prompts/00-feasibility.md`, placeholders filled, in the target repo. Only after a go verdict do prompts `01`–`06` follow, in sequence and gate by gate.